# How to Prepare a Python Environment for the Claude Cookbook Skills Notebook

These steps set up the "Introduction to Claude Skills" notebook from the Claude Cookbook (published October 14, 2025), which uses the `anthropic` Python SDK. The environment setup is needed only the first time.

**1. Create and activate a virtual environment** in the skills directory, then install the dependencies.

```bash
cd /path/to/claude-cookbooks/skills
python -m venv venv
source venv/bin/activate   # macOS/Linux
# venv\Scripts\activate    # Windows
pip install -r requirements.txt
```

**2. Point the notebook at that environment.** In VSCode, click the kernel picker at the top right, choose "Python Environments...", and pick `./venv/bin/python`. In Jupyter, open Kernel → Change Kernel and select the kernel matching your venv.

**3. Add your key.** Run `cp .env.example .env`, then set `ANTHROPIC_API_KEY` inside `.env`.

**4. Confirm the SDK version.** The notebook needs `anthropic` 0.71.0 or later. For an older install, run `pip install anthropic>=0.71.0` and restart the Jupyter kernel so that it picks up the new version.

**5. Load the settings and build the client.** The notebook looks for `.env` in the parent of its working directory:

```python
import os
from pathlib import Path
from anthropic import Anthropic
from dotenv import load_dotenv

load_dotenv(Path.cwd().parent / ".env")
API_KEY = os.getenv("ANTHROPIC_API_KEY")
MODEL = os.getenv("ANTHROPIC_MODEL", "claude-sonnet-4-6")
client = Anthropic(api_key=API_KEY)
```

When `ANTHROPIC_MODEL` is unset, the model falls back to `claude-sonnet-4-6`. The client carries no beta headers; the ones that Skills need are added to each request that uses Skills.